**Q: Our advisor results come back encrypted, so I can't read them. Am I blind to truncation?**

No. When the advisor model reaches its cap, the content of the `advisor_tool_result` block carries `stop_reason: "max_tokens"`. The Claude Messages API advisor tool (beta) does this on both result variants, plaintext `advisor_result` and encrypted `advisor_redacted_result`, whichever advisor model you use:

```json
{
  "type": "advisor_tool_result",
  "tool_use_id": "srvtoolu_abc123",
  "content": {
    "type": "advisor_redacted_result",
    "encrypted_content": "EqQBCkYIBRgC...",
    "stop_reason": "max_tokens"
  }
}
```

Use the field to spot truncated advice, then decide whether to raise the cap or let the executor model continue with partial guidance. The signal appears only when `max_tokens` is set on the `advisor_20260301` tool definition itself.